**What `SessionStatusIdle` carries (Claude Managed Agents, Rust SDK)**

`SessionStatusIdle(idle)` holds two separate fields in the Rust SDK's Managed Agents (beta) event stream. `stop_reason` is read with `idle.stop_reason.kind()`. `stop_details` is optional, and when present its `kind()` names why the session stopped early, a refusal being one example. Inspect `stop_details` ahead of any `break`, otherwise the cause never reaches the log. Below, `Event` is an alias for `BetaManagedAgentsStreamSessionEvents`.

```rust
Event::SessionStatusIdle(idle) => {
    if let Some(details) = &idle.stop_details {
        eprintln!("Stopped early: {}", details.kind());
    }
    if idle.stop_reason.kind() != "requires_action" {
        println!("Stopped: {}", idle.stop_reason.kind());
        break;
    }
}
```